**Q: My understanding is that ip-legal's invention screen is never supposed to call something patentable, however strong it looks. Correct?**

That's right. The `invention-intake` skill in Anthropic's claude-for-legal repository tells Claude never to conclude that an invention is "patentable." The screen has only three possible findings. The invention passes the initial screen and warrants a prior-art search and registered-practitioner review; it needs more information; or it hits a disqualifier. For the cases where the answer is unclear, the skill's instruction is: "If uncertain, flag — a registered patent attorney or agent decides." So even a disclosure that clears every check comes back as one that warrants investigation.